Vague instructions fed in gradually over many turns tend to lower token efficiency and sometimes lower the quality of the result, Anthropic found. Its remedy, published in April 2026, is a well-specified first turn that states what the work is meant to achieve, its constraints, its acceptance criteria and where the relevant files are. The working relationship then resembles delegation to a capable engineer more than line-by-line pair programming. Anthropic gives this advice for using Claude Opus 4.7 in Claude Code.